During a live e-sports tournament, organizers postpone the semifinal, and the fan-facing agent built on the Claude API has to stop quoting the old start time. The developer's first version regenerates the system prompt with the new schedule, which invalidates the prompt cache of every open conversation.

The system prompt should stay exactly as it is. The harness delivers the new instruction as an extra entry at the end of `messages[]`:

```
{"role": "system", ...}
```

No beta header is needed, and the cached prefix stays intact. Mid-conversation system messages work only on supporting models, so the developer needs a second path for a model that lacks support. There, the postponement notice goes into the user turn as a `<system-reminder>` text block.